If Claude Desktop can't read its own record of a user's migration to Claude Enterprise, it halts that user's migration and reports `unknown`, a case for the Anthropic account team. With nothing to migrate, it reports `nothing_to_copy`, explains in `reason`, and skips whatever remains in `pending`. Outstanding steps produce `in_progress` and are named in `pending`. Once all steps applicable to the computer have run, the value is `complete`, and `completedAt` holds the time Claude first saw that. These values fill the `state` field of each entry in `history-import-status.json`, written by version 4.16336.0 and later.